**Q: My whole state machine is brand new, so in html-plan I put a plus in front of every state and arrow, correct? Any limits I should know?**

No. If the whole machine is new, mark nothing. In an html-plan `doc-machine`, the `+` and `-` marks work on arrows only, never on states, and `+` is for an arrow that hangs on a decision:

```
+ failed  -retry->  sending   : retry ×3
```

There are limits as well. Pack, the step that bundles the page into a single file, refuses states that cannot be reached and dead ends that are not marked `final`. The html-plan blocks reference also says to keep a machine to 8 states.